Dmitri operates an API gateway. Dozens of companies buy access to Claude through him and build their own software on top. Since he has no end-user app of his own, he assumes that per-customer tagging of requests is someone else's job.

That assumption is wrong, because user profiles apply to gateways and resellers too. A user profile is an opaque identifier that a platform assigns to an end customer and sends with every request made for that customer, so Anthropic can tell each customer's traffic apart. Dmitri should create one profile for each company that buys API access from him. On each of those profiles, he sets `access_type` to `passthrough`. His gateway then stores the ID that Anthropic returns for each company and includes it on that company's requests.